Delight.ai's customer support agents went through three stages, as Clara Park of Sendbird's AI/ML team described them. Early on they were plain RAG chatbots. The industry then entered a "deflection era," in which the goal was keeping tickets away from human agents by having AI resolve the simple ones. As models improved at tool calling, longer context, and reasoning through multi-step problems, the agents came to cover the full lifecycle of a request. In Park's example, one conversation handles a plan change, an overcharge from last month, and a payment method update.